A systems administrator at a property management company is setting up a Zoom chat bot and looks through her code for the place to list its permissions. She finds nowhere obvious to put them.

For Zoom S2S OAuth and Chatbot apps, scopes (the permission strings that limit API access) are set during app creation in Zoom Marketplace. The OAuth skill of the Zoom plugin in Anthropic's knowledge-work-plugins repository gives the steps. She goes to her app at https://marketplace.zoom.us, clicks the "Scopes" tab, selects the required scopes, which may be Classic or Granular, and clicks "Continue". The token then includes all configured scopes, so whatever she ticks on that tab is what the bot holds. User OAuth and Device Flow apps work differently and request scopes in the authorization URL.